SEP-2484 (created 2026-03-27) decides which Model Context Protocol (MCP) SEPs need conformance tests by asking about observable behavior, not about size or importance. It rejected the alternative of gating only "major" SEPs, since "major" is a subjective label. The observable-behavior scope is objective: a conformant peer either can detect the change or cannot. Standards Track SEPs that change observable protocol behavior need a conformance scenario before `Final`, while those with no such behavior are exempt, as are Process and Informational SEPs.